Priya is starting her third year of law school with a folder of old work: last year's outlines, essays with professors' grades on them, syllabi and practice sets. She has just added a study tool to Claude and wonders how it will learn anything about her courses or how she likes to study.

The Law Student plugin in the Claude marketplace handles this with its cold-start-interview skill, which the listing describes as an "About-you interview and materials intake." It covers the student's classes, bar jurisdiction and learning style, where the choice is drill-me vs explain-to-me. The materials it takes in are past outlines, graded essays, old exams, MBE (Multistate Bar Examination) sets, syllabi and papers. Priya can prepare by gathering those items from her folder and deciding which learning style she prefers.